**Cutting advisor output about 7x with almost no truncation**

Uncapped, an advisor model averaged about 4,200 to 5,900 output tokens on Anthropic's hard reasoning benchmark (40 samples per configuration). A 2048-token limit brought that to about 630 to 840, roughly 7x less, with near-zero truncation and no quality loss detected. The lowest allowed limit, 1024, gave about 370 to 480 tokens, roughly 10x less, but truncated around 10 percent of calls. Start with `max_tokens: 2048` on the definition of Claude Platform's beta advisor tool, `advisor_20260301`, in the Messages API.